Five or more seconds of a spinner is what a user sees when a typical rendered commerce response, 500–700 output tokens long, arrives without streaming. To avoid that wait, a harness can forward every parameter of a presentation tool (a UI component expressed as a tool call) to the client while it is still streaming and build the page up piece by piece. This is the first of two perceived-latency techniques, neither requiring a change to the model, that Ali Shazal and Matthew Koen describe in Anthropic's September 2, 2026 article "A guide to the anatomy of effective commerce agents."